**The Unity skill in the Zoom plugin**

Anthropic's GitHub repository anthropics/knowledge-work-plugins includes a partner-built Zoom plugin, which its README describes as a Claude plugin for planning, building and debugging Zoom integrations. One of the skills inside that plugin is `zoom-video-sdk-unity`, defined in the file `partner-built/zoom-plugin/skills/video-sdk/unity/SKILL.md`. Its subject is Zoom Video SDK for Unity wrapper integrations, and it is meant to be used when building Unity apps that integrate the Zoom Video SDK wrapper APIs.

The file opens with frontmatter, a block of metadata set between two `---` lines:

```yaml
---
name: zoom-video-sdk-unity
description: |
  Zoom Video SDK for Unity wrapper integrations. Use when building custom Unity-based
  video session experiences and mapping Unity scene/UI state to Video SDK events.
user-invocable: false
triggers:
  - "video sdk unity"
  - "zoom unity sdk"
  - "unity custom video"
  - "unity video session"
  - "unity video wrapper"
---
```

Two kinds of work are named in the description. The first is building a custom video session experience based on Unity. The second is mapping the state of a Unity scene and its user interface to the events of the Zoom Video SDK.

After the description come two further fields. The `user-invocable` field is set to `false`. The `triggers` field holds five phrases, and each of them contains the word "unity", paired with terms such as "video sdk", "custom video", "video session" and "video wrapper". Only one of the five, "zoom unity sdk", includes the word "zoom".